Technology Development, a framework in the Optimization Function Selection skill of Anthropic's bio-research plugin, judges a tool by how widely it will be used and how critical it is for the application. A high score on either axis is sufficient. Its "Critical Rule" reads: "A tool that won't be widely used AND isn't critical for an application probably isn't worth building." The key questions ask how many labs would adopt the tool, for what fraction of experiments it is the enabling technology, what becomes possible that wasn't before, and how hard it is to implement.